**Which services were new when Claude's enterprise-managed authorization went GA?**

Three were added: Datadog, Notion, and Slack. Anthropic's Claude changelog announced support for them together with the news that the feature had left beta and become generally available. Enterprise-managed authorization lets admins on Team and Enterprise accounts provision MCP connectors, Claude's links to outside services, through their identity provider, starting with Okta. The three additions joined seven other supported services: Asana, Atlassian, Canva, Figma, Granola, Linear, and Supabase.